A `base64` source is how the Claude API's web fetch tool returns a PDF. Within the `web_fetch_result`, the document block's `source` object has `type` set to `"base64"`, `media_type` set to `"application/pdf"`, and the encoded file in `data`. The example below shows the result object for a fetched paper, with the encoded data shortened.

```json
{
  "type": "web_fetch_result",
  "url": "https://example.com/paper.pdf",
  "content": {
    "type": "document",
    "source": {
      "type": "base64",
      "media_type": "application/pdf",
      "data": "JVBERi0xLjQKJcOkw7zDtsOfCjIgMCBvYmo..."
    },
    "citations": { "enabled": true }
  },
  "retrieved_at": "2025-08-25T10:30:02Z"
}
```